**By the names, I'd guess `max` effort is a small notch above `xhigh`. What do the token counts look like on Claude Opus 5.5?**

The gap was large in Anthropic's test. Effort is the Claude API setting for how many tokens Claude spends on a response. Across three runs of one prompt on Claude Opus 5.5, `xhigh` produced 655–722 output tokens with 234–275 thinking tokens. At `max`, the same prompt produced 3,352–6,835 output tokens with 2,958–6,427 thinking tokens.

The `max` runs were also spread much more widely: thousands of tokens separated its smallest and largest runs, while the `xhigh` runs differed by under 70 output tokens. These figures belong to that prompt and that model. Another prompt or model gives different counts, and only certain models support `xhigh` and `max`.